An unwieldy prompt and a prompt with too little coverage are two different symptoms with a shared origin. The unwieldy one can appear when a Claude ticket router gains classes, since each increase calls for additional samples. Thin coverage can appear when customer requests differ greatly from one another and a lone prompt struggles to represent enough of them. Both trace back to providing examples, which remains the most effective way to raise classification performance with Claude.